Jonas, a product manager, has just finished authorizing the Slack connector on claude.ai after running `claude mcp login "claude.ai Slack" --no-browser` on his desktop. He has one Claude Code session that has been going since the morning and plans to open another after lunch. He wonders whether either needs more setup.

The answer differs for the two. Any Claude Code session started after the authorization connects to the claude.ai connector with no further step, so the afternoon one is ready at once. The morning session was already running, so it needs a reconnect, using the connector's name without quotes:

```text
/mcp reconnect claude.ai Slack
```

Jonas can enter this at the Claude Code prompt. Through Remote Control he can also send it from the Claude mobile app or the web, provided the session runs in an interactive terminal.